`response.usage.iterations` holds the served-by signal for the Claude API's server-side refusal fallbacks (beta `fallbacks` parameter). An entry of type `"fallback_message"` shows that a fallback model ran, and this covers sticky turns, which carry no `fallback` block. Pair the check with `stop_reason`, because the fallback model can itself refuse. In TypeScript:

```typescript
const fallbackRan = (response.usage.iterations ?? []).some(
  (entry) => entry.type === "fallback_message",
);
if (fallbackRan && response.stop_reason !== "refusal") {
  console.log(`Served by ${response.model}`);
}
```

When both conditions hold, `response.model` names the model that served the response.